**Managed Agents: how do I tell a built-in tool call from an MCP one in the event stream?**

The event type tells you. When a Claude Managed Agents session uses a built-in tool, meaning one from `agent_toolset_20260401`, it emits `agent.tool_use`, and the outcome comes back as `agent.tool_result`. When the agent uses an MCP tool, the pair is `agent.mcp_tool_use` and `agent.mcp_tool_result`.

The two call events share permission information. Each carries `evaluated_permission`, whose value is `allow`, `ask` or `deny`, and each usually carries an `evaluation` field as well. Since `evaluation` is only usually present, write your handler so that it copes with its absence. Custom tools have a third type of their own, `agent.custom_tool_use`.